`max_tokens` in the Anthropic Python and TypeScript SDKs, spelled `MaxTokens` in the C# and Go SDKs, is the token field of a Messages API request. The Claude API quickstart sets it to 1000 in each SDK example. Two other values accompany it: a model and a messages list holding one user message. In Python, the three look like this:

```python
import anthropic

client = anthropic.Anthropic()

message = client.messages.create(
    model="claude-opus-5-6",
    max_tokens=1000,
    messages=[{"role": "user", "content": "Name three uses of copper."}],
)
```